**Q: For dropouts I've always carried the last value forward. Surely that's the default in Anthropic's clinical-trial-protocol skill too?**

No. The skill (anthropics/healthcare repository) says LOCF, last observation carried forward, is generally not recommended unless it is the field standard. It notes that LOCF assumes no change after dropout.

Among the primary approaches in protocol Section 9.4.10 is multiple imputation, which fills in missing values several times over. The skill describes it as using MICE (multiple imputation by chained equations) or a similar method, with 20-50 imputations combined via Rubin's rules. Multiple imputation rests on the assumption that data are missing at random (MAR). Whichever method is selected, the protocol gives a rationale based on expected missingness patterns and the literature.